Inside `deployment-weekly-field-digest.yaml`, the deployment file of the Field monitor quickstart for Claude Managed Agents, there are seven top-level keys. In order they are `name`, `agent`, `environment_id`, `vault_ids`, `initial_events`, `schedule` and `budget`. The first four fit on one line each, while the last three contain nested values.

```yaml
name: Weekly field digest
agent: "./agent.md"
environment_id: "./environment.yaml"
vault_ids: []
initial_events:
  - type: user.message
    content:
      - type: text
        text: |-
          Run your scan for the past 7 days and write this week's digest.
schedule:
  type: cron
  expression: "0 9 * * 1"
  timezone: America/Los_Angeles
budget:
  type: limit
  max_list_cost:
    currency: USD
    amount: "500"
```